System prompt interpolation is the recommended way to pass a runtime language choice to Claude. The application inserts the language the user selected into the system prompt, so Claude does not have to infer it from the message. In the Anthropic Python SDK, with Claude Opus 5.6:

```python
client = anthropic.Anthropic()
language = "Korean"  # the user's selection

message = client.messages.create(
    model="claude-opus-5-6",
    max_tokens=1024,
    system=f"Always respond in {language}, regardless of the language the user writes in.",
    messages=[{"role": "user", "content": "How do I reset my password?"}],
)
```